If you want your application to decide what happens after a Claude refusal's credit token is rejected, let the retry fail. A 400 error hands control back to your code, which can then choose the next request. Choose it with care, because a retry that doesn't continue the partial response can run and bill server tools again. You get this behavior by default: pass `fallback_credit_token` as a plain string on the retry, under the Messages API's fallback credit beta (`fallback-credit-2026-07-01`).